**Could someone show a working Python example for inviting a person to Claude Enterprise, and tell me what fields come back?**

With the Anthropic Python SDK and an Enterprise Admin API key:

```python
client = anthropic.Anthropic()

invite = client.organization.invites.create(
    email="newhire@example.com",
    role="managed",
    rbac_group_ids=["rbac_group_01UvWxYzAbCdEfGhIjKlMn"],
)
```

This call needs the `write:members` and `write:rbac_groups` scopes. The Admin API returns an invite like this one:

```json
{
  "type": "invite",
  "id": "invite_01QrStUvWxYzAbCdEfGhIj",
  "email": "newhire@example.com",
  "role": "managed",
  "invited_at": "2026-07-06T16:20:11Z",
  "expires_at": "2026-07-27T16:20:11Z",
  "accepted_at": null,
  "status": "pending",
  "rbac_group_ids": ["rbac_group_01UvWxYzAbCdEfGhIjKlMn"]
}
```

The `type` is `invite`, and the `id` starts with `invite_`. Your `email`, `role` and `rbac_group_ids` appear next to the `invited_at` and `expires_at` timestamps. While `status` is `pending`, `accepted_at` is null.